Claude for M365 causes fewer slowdowns when each step is allowed to finish in the Office app. While Claude works, do not click, type, edit, run macros or start a data refresh. A refresh that is already running should be either waited out or stopped with Esc or Stop Refresh. If Office asks whether to keep running the add-in, choose to continue.